**Packages and subpackages in the Claude API Java SDK**

Types in the Claude API Java SDK are organized by package, and some packages have subpackages with contents of their own. This matters because a Java wildcard import covers only the package it names and never the subpackages below it.

The message types show the effect. `com.anthropic.models.messages` contains the non-beta content block and caching classes: `TextBlockParam`, `ContentBlockParam`, `ToolUseBlockParam`, `ToolResultBlockParam` and `CacheControlEphemeral`. One level down, `com.anthropic.models.messages.batches` contains the Batch API classes: `BatchCreateParams`, `MessageBatch`, `BatchResultsParams` and `MessageBatchIndividualResponse`. A file that begins with `import com.anthropic.models.messages.*;` can refer to `TextBlockParam`, but it cannot refer to `MessageBatch` by its simple name until the batches package is imported as well.

```java
import com.anthropic.models.messages.CacheControlEphemeral;
import com.anthropic.models.messages.TextBlockParam;
import com.anthropic.models.messages.batches.BatchCreateParams;
import com.anthropic.models.messages.batches.BatchResultsParams;
import com.anthropic.models.messages.batches.MessageBatch;
```

The client types are also listed under a parent prefix and a child prefix. `AnthropicClient` and `AnthropicOkHttpClient` are located under `com.anthropic.client` and `com.anthropic.client.okhttp`.

Exceptions have a package of their own outside `com.anthropic.models`. The typed exceptions, which are the named classes that a `catch` clause can select, are in `com.anthropic.errors`. Examples are `RateLimitException`, `NotFoundException` and `AnthropicServiceException`.

A Java class that creates a client, builds text blocks, works with the Batch API and catches `RateLimitException` therefore draws on four areas: the client prefixes, `com.anthropic.models.messages`, its `batches` subpackage and `com.anthropic.errors`.